`budget` is an attribute of the `anthropic_beta_deployment` resource in the Anthropic Terraform provider, and it requires a nested `limit`. Inside `limit`, the optional `max_list_cost` sets the maximum list cost that a session may accrue. The provider's reference states that list price is used regardless of any negotiated discount, so the cap fires at or before the actual charge. The amount below is in cents and means $25.00.

```terraform
budget = {
  limit = {
    max_list_cost = { amount = "2500", currency = "USD" }
  }
}
```